**How do I archive a federation rule through the Claude API?**

Send a `POST` request to the rule's `/archive` path, putting the rule's ID in place of `{federation_rule_id}`:

```
POST /v1/organizations/federation_rules/{federation_rule_id}/archive
```

This is the Archive Federation Rule operation in the Claude API's beta organization endpoints. The request has to carry an OAuth access token with the `org:admin` scope. You can get that token by running `ant auth login --scope org:admin` or through a workload identity federation rule. An Admin API key is not accepted for archiving, just as it is not accepted on any other federation rule endpoint.